Shipping quotes at an art gallery depend on a courier's rate page and on crate sizes from the gallery's inventory function. A Python script has `claude-opus-5-6` request both in one turn, runs the function, and now needs to hand the output back.

The Claude API is holding `web_fetch`, a server tool it runs itself, until the client results arrive. With the Anthropic Python SDK, where `tool_results` holds one `tool_result` per `tool_use` block:

```python
if response.stop_reason == "tool_use" and tool_results:
    continuation = client.messages.create(
        model="claude-opus-5-6",
        max_tokens=4096,
        tools=tools,
        messages=[
            *messages,
            {"role": "assistant", "content": response.content},
            {"role": "user", "content": tool_results},
        ],
    )
```

The guard confirms that Claude stopped for client tools. The user message holds the results and nothing more. Reuse the original `tools`, because dropping the waiting tool produces a 400 whose message ends ``but no `web_fetch` tool was provided``.